**Cowork runs from my desktop, so a custom connector can reach a server on my office network, right?**

No. In Claude Cowork, connectors reach external services through Anthropic's cloud, not through your local network. A custom connector therefore has to point to a server that is reachable over the public internet from Anthropic's IP ranges. A server that sits behind a firewall or on a private network needs to meet the network requirements for custom connectors first.

Connectors are what link Claude to services such as Google Drive, Gmail, Slack, and DocuSign. A Claude plugin can bundle them, so the right services are set up for a workflow without you connecting each one separately.